A learner who wants to check their understanding along the way gets a quiz after every module: eight module quizzes and one final assessment quiz, 9 in all, with a completion badge listed at the end. The first of them tests the material on accessing Claude with the API and has a listed length of 5 minutes. This is how assessment is arranged in "Claude with Google Cloud's Vertex AI", a Claude Academy course.